**Q: No caching enabled. Does Claude keep any of its input processing between requests?**

No. Without prompt caching enabled, Claude discards all the computational work it did on a request's input once it has sent the response. That covers tokenizing the prompt (breaking it into smaller units), creating embeddings (mathematical representations of each token) and adding context from the surrounding text.

None of it carries over. If your next request contains the same text, Claude processes that text from the beginning. Prompt caching is the feature that changes this: Claude saves the preprocessing work in a cache instead of discarding it, and it can read the work back when exactly the same content appears again.